**Which value from a Claude upload response do I need to keep?**

*The Java upload call gives me back a `FileMetadata` object. I'm new to this and unsure which part of it later calls care about.*

Keep the string from `id()`. In the Claude Java SDK, `FileMetadata` describes a file uploaded through the Files API, and its `id()` is the file's identifier. It has two jobs. Passed to `DocumentBlockParam.builder().fileSource(...)`, it references the file from a message. It is also the `fileId` argument of the per-file methods.

```java
String fileId = meta.id();  // meta is the FileMetadata returned by upload

DocumentBlockParam doc = DocumentBlockParam.builder()
    .fileSource(fileId)
    .build();

client.files().retrieveMetadata(fileId);
client.files().download(fileId);
client.files().delete(fileId);
```

The Files API is out of beta, and these calls run without a beta header on SDK 2.56.0 or later. A message referencing an expired file fails.